**Migration and documentation agents**

Among the specialized agents described in Anthropic's guide "Scaling agentic coding across your organization," two deal with software that is changing: one carries out a technology transition, and the other keeps the written record current as code changes.

The first type is the migration and modernization specialist, an agent built for one specific technology transition. The guide illustrates it with a legacy-to-cloud agent. Such an agent might understand the COBOL patterns in an organization's existing mainframe code and convert them systematically to containerized microservices. In this example the architecture is updated while the business logic is maintained. The wording is conditional: the guide describes what such an agent might do.

The second type is the continuous documentation engine. This agent monitors code changes, understands architectural decisions, and updates technical documentation automatically. The guide names three kinds of material that it can keep in sync with the actual implementation: API documentation, system diagrams and runbooks.

Architecture figures in both descriptions. The migration specialist changes it, and the documentation engine has to understand the decisions behind it.

The same chapter, whose insights date from August 2025, also comments on pace. Anthropic stated that the organizations seeing the most success with agentic coding were the ones that built the strongest foundations, and that they were not the ones that moved fastest.